`build-zoom-rest-api-app`, the Zoom REST API skill in the Zoom plugin of `anthropics/knowledge-work-plugins`, records a daily cap on meeting operations: 100 meeting creates/updates per user per day. The skill describes this as a hard per-user limit that is not related to rate limits, so it stands apart from the per-second quotas set by plan. For bulk operations, its recommendation is to distribute meeting creation across host users.